An app that runs a Claude Code older than the one bundled with the Claude Agent SDK for TypeScript got a warning in version 0.3.326: update Claude Code, or keep command-line delivery of MCP servers explicitly.

```ts
mcpServersDelivery: 'argv'
```

Passing `mcpServers` on the command line was the default at the time, but 0.3.326 deprecated it and said a later release would send them in the initialize request by default, which 0.3.333 then did. That newer route requires the bundled Claude Code or newer, and 0.3.326 introduced it as `mcpServersDelivery: 'initialize'`.